**Exercise: predict the status code**

All five requests are sent from a `limited` cloud sandbox in Claude Managed Agents (beta, header `managed-agents-2026-04-01`). For each, name the error and when it applies.

1. A Go program changes only the `DisplayName` of a vault credential, using a key from the session's organization.
2. A script validates an `mcp_oauth` vault credential with another organization's key.
3. A self-hosted worker running in the sandbox returns a tool result.
4. A script rotates a repository's token with a key from the session's organization.
5. A script uploads a file through the Files API with another organization's key.

**Answers**

1. 403, starting at a later date than the December 14, 2026 rollout that applies to another organization's key. A name-only edit is still a credential update. The same error and timing cover `metadata` edits, creating or updating a vault, and creating a `static_bearer` or `environment_variable` credential or updating its `auth` (`Auth` in Go and C#). The name field is `display_name` in general, `displayName` in Java and PHP, and `DisplayName` in C# and Go.
2. Either 400 or 403, and it already fails. The session's organization's key gets 400, also already.
3. The result travels as a session event, so it fails as session events do: 400 for the session's organization, 400 or 403 for another, in stages from December 14, 2026.
4. 400, in stages from December 14, 2026. Adding a file to a session behaves identically, and another organization's key gets 400 or 403 for both.
5. 404, not 403, in stages from December 14, 2026. Downloads match this, while the remaining Files API requests return 403 with another organization's key.